Inbound vendor non-disclosure agreements (NDAs) at the cybersecurity company Cyera get a pre-review before a lawyer responds. Each agreement is checked against the company's positions for terms that go too far or are too weak, and draft response bullets are prepared, which the lawyer then reviews and sends. Anthropic's case study identifies the tool doing this first pass as the legal team's Claude Cowork plugin, which contains 20 playbooks.